**Aren't batches only for one-shot prompts? I have follow-up questions that depend on earlier back-and-forth with Claude.**

A batched request can carry conversation history. In the Message Batches API, list the earlier turns in the `messages` array of the request's `params`, marking each with the `user` or `assistant` role. The Claude Cookbook's Python example (October 8, 2024) sends a user question, an assistant reply and a follow-up user question as a single request:

```python
{
    "custom_id": "multi-turn",
    "params": {
        "model": "claude-sonnet-5-5",
        "max_tokens": 1024,
        "messages": [
            {"role": "user", "content": "What is DNA?"},
            {"role": "assistant", "content": "DNA is like a blueprint for living things..."},
            {"role": "user", "content": "How is DNA copied?"},
        ],
    },
}
```

All three turns share the one `custom_id`.